`${CLAUDE_PLUGIN_ROOT}`, the variable holding a Claude Code plugin's absolute path, appears in two forms in the plugin-dev plugin's command-development skill. Paired with inline bash execution, it runs plugin scripts, as in this command that allows only node:

```markdown
---
description: Analyze using plugin script
allowed-tools: Bash(node:*)
---

Run analysis: !`node ${CLAUDE_PLUGIN_ROOT}/scripts/analyze.js $1`

Review results and report findings.
```

Paired with the `@` file-reference syntax, it includes plugin files such as `@${CLAUDE_PLUGIN_ROOT}/config/settings.json` or `@${CLAUDE_PLUGIN_ROOT}/templates/report.md`.